A machine learning engineer is designing the input stage of a system that analyzes sound and pictures from Zoom calls. Before writing any conversion code, he needs to know exactly what format the media will arrive in.

The Zoom Meeting SDK for Linux offers raw data access in two formats, as listed in the SDK overview of the Zoom plugin's `meeting-sdk/linux` skill. Video comes as YUV420. Audio comes as PCM at 32kHz.

Those are the formats his pipeline has to accept when the bot uses raw recording, which the skill recommends when a bot must own PCM/YUV media or feed an AI pipeline directly. To get the audio, the bot calls `StartRawRecording()` and then subscribes:

```cpp
GetAudioRawdataHelper()->subscribe(new MyAudioDelegate());
```

If he wanted MP4 or M4A files instead, the skill directs him to Zoom cloud recording plus webhooks.